The GJSON path `content.0.text` selects the text of the first content block in an event. Passed to `--transform` on `ant beta:sessions:events list`, it lets Anthropic's `ant` CLI print the text of a Claude Managed Agents session's events instead of whole event objects:

```sh
ant beta:sessions:events list --session-id "$SID" --transform 'content.0.text' -r --format json
```

`$SID` holds the session ID. List endpoints in `ant` paginate automatically; `--max-items N` caps the total number of results, whereas `--limit` sets only the server page size.